A front-end tester wants the agent's browser fixed at 1280 by 720. Environment variables hold only text, so he wonders how to pass a width and height pair, and whether booleans and numbers will arrive as the wrong type.

The computer-use-best-practices quickstart in Anthropic's claude-quickstarts repository handles the conversion. String values are coerced to the type declared for that field on the `Config` dataclass in `constants.py`. The string `"true"` becomes `True`, `"80"` becomes the number `80`, and `"1280x720"` becomes the tuple `(1280, 720)`. For optional ints, `"none"` becomes `None`.

Pinning the viewport therefore takes one variable, with the two numbers joined by an `x`:

```bash
CU_BROWSER_VIEWPORT=1280x720 python -m computer_use "..."
```

The name follows the quickstart's override pattern, `CU_<FIELD_NAME>=value`.